A chess-coaching site has rewritten the folder of instructions that guides Claude's move-by-move game commentary. The author wants to see each revision running against sample games right away, while paying students keep the commentary they have now.

The folder is an Agent Skill: a `SKILL.md` file plus bundled files, distributed with the Skills API. Development and production call for opposite version choices. In development and testing, the recommended practice is to run the latest version, because that is how a change gets validated before it is promoted. A request gets the latest version simply by omitting `version`.

Production is the exception. Student-facing requests should pin the Skill to a specific version; otherwise each draft the author uploads to the workspace would reach students at once. The full evaluation suite runs before a new version is promoted.